An administrator who wants to control which mods load in Claude Code, and what the plugins people install may do, edits managed settings along the path `pluginConfigs`, then `"cc-plugin-sec-default@builtin"`, then `options`. For instance, this entry limits mods to those the organization deploys and those built in:

```json
{ "pluginConfigs": { "cc-plugin-sec-default@builtin": { "options": { "allowManagedModsOnly": true } } } }
```

The same object also accepts `forceHotReloadPrompt`, `allowModsToOverrideDenyRules` and `allowModsToWriteUserSettings`. These four keys make up the administrator options of the built-in `sec-default` mod.